**I'm writing a loop to page through the security posture controls in Claude's Compliance API. Where's the cursor? And can I mark any control that doesn't show up as passed?**

Drop the loop, because there is nothing to page through. `GET /v1/compliance/organizations/{organization_id}/security_posture` puts every control it reports into one `controls` list. That list is not paginated, and it is never empty.

Do not score absent controls as passed. A control can have no entry at all, for example when it is about a feature that the organization cannot have. Its absence is therefore not evidence that the organization met the control. If your report compares the response against a list of controls you expected, keep the missing ones out of the pass count.